**Decision guide: which URL and credentials for Create User Profile?**

Create User Profile registers one of a platform's end customers. The example JSON body and the headers `Content-Type: application/json` and `anthropic-version: 2026-10-21` are identical in all three places where the call can be sent. The address and the way a curl request proves its identity are what differ.

**You call the Claude API directly.** Send the request to `https://api.anthropic.com/v1/user_profiles` and pass your Anthropic API key as a bearer token. The example call uses no beta header.

```bash
-H "Authorization: Bearer $ANTHROPIC_API_KEY"
```

**You use Claude Platform on AWS.** The host includes your region: `https://aws-external-anthropic.$AWS_REGION.api.aws/v1/user_profiles`. AWS SigV4 request signing takes the place of the Anthropic API key, and the request names a workspace.

```bash
--aws-sigv4 "aws:amz:$AWS_REGION:aws-external-anthropic" \
--user "$AWS_ACCESS_KEY_ID:$AWS_SECRET_ACCESS_KEY" \
-H "x-amz-security-token: $AWS_SESSION_TOKEN" \
-H "anthropic-workspace-id: $ANTHROPIC_AWS_WORKSPACE_ID"
```

**You use Google Cloud (Anthropic managed).** The path includes your project and the `global` location: `https://claude.googleapis.com/v1/projects/$ANTHROPIC_GOOGLE_CLOUD_PROJECT/locations/global/claudeOrganization/invoke/v1/user_profiles`. The bearer token is a Google access token printed by `gcloud`.

```bash
-H "Authorization: Bearer $(gcloud auth application-default print-access-token)"
```

The direct and Google Cloud requests look alike because both use `Authorization: Bearer`, but the tokens come from different issuers: an Anthropic API key in the first case and a Google access token in the second. The AWS request is the one with no hand-written `Authorization` header, since curl signs it from the access key ID and secret access key. All three URLs end in `/v1/user_profiles`.